Priyanka maintains a build pipeline and wants Claude Code to run the test suite on every push. Nobody watches the job, so a request for approval has no one to answer it, and she wants anything unexpected refused.

The `dontAsk` permission mode is best for locked-down CI and scripts. It runs file reads inside the working directories and tools that were pre-approved, and it denies anything that would otherwise prompt.

```bash
claude -p "run the test suite" --permission-mode dontAsk --allowedTools "Bash(npm test)" "Read"
```

Here `--allowedTools` pre-approves `npm test` and the `Read` tool. The denial has one exception: a mod that she installed can still approve some of the calls that would prompt. Cloud sessions also ignore `dontAsk` when it comes from settings files. No isolation is needed beyond what her CI runner provides.